A school district's IT coordinator knows the name of the page he needs, Capabilities, but can't remember which heading it falls under in Claude's reorganized admin area. His habit is to click through each group until it turns up, which gets tiresome several times a day.

Search is the faster route. In the new Organization settings layout on Claude Team and Enterprise plans, Search is at the top of the page and finds a setting by name. On most pages a keyboard shortcut opens it: Cmd+K, or Ctrl+K on Windows. The coordinator works on a Windows laptop, so he presses Ctrl+K and types "Capabilities." The shortcut works on most pages but not necessarily all of them, so if pressing it does nothing, he can go to the search box at the top of the page directly.